A recipe-planning app pages its on-call developer whenever Anthropic reports trouble with the company's own encryption key. The page says something changed, and the developer wants the handler to learn the key's present condition automatically.

The Admin API's key validation request fits here. On receiving `external_key.failed` or `external_key.recovered` from organization webhooks (beta, Claude API), the handler first returns a `2xx` response. It then validates the customer-managed encryption key, which the Admin API calls an external key:

```
POST /v1/organizations/external_keys/{external_key_id}/validate
```

The `{external_key_id}` value comes from the event's `data.id`, which starts with `ekey_`. The request needs an Admin API key or an access token with the `org:admin` scope. The same sequence applies to both events. The `status` in the response, `failure` or `success`, decides what the handler does next.